**`experimental-claude-tag-2026-10-21`**

`experimental-claude-tag-2026-10-21` is the beta header of the Claude Tag API, the interface for managing Claude Tag settings on Slack channels and Slack workspaces. The header marks the API's status, which is beta. Access also depends on the kind of organization: the Claude Tag API is offered to Claude Enterprise organizations and to no others, so sending the header doesn't make the API available to an organization of another type.